**Q: I'm new to the Claude Tag API. How do I remove all plugins from a Bundle? My team uses Go, Java and the CLI.**

Call Update Bundle Plugins with an empty list. The JSON body is:

```json
{"plugin_ids": []}
```

In Go, set `PluginIDs` to `[]string{}`. In Java, pass `List.of()` for `pluginIds`. On the CLI, use `--plugin-id '[]'`. Leaving the field out of the request doesn't clear anything, because an omitted field changes nothing.

Check the list before you empty it, since removed plugins can't always be added back to the Bundle. The Claude Tag API is in beta and is available to Claude Enterprise organizations only.